**Test plan: fixtures for a Python renderer of Claude progress updates**

This renderer shows progress updates (beta), the notes that Claude Fable 5.2 writes as `thinking` blocks between tool calls. Requests to the Claude API use `display: "updates"` with the `thinking-display-updates-2026-08-18` beta, and the function reads the response's `content` list as dictionaries.

```python
INTERRUPTED = "This part of the response was interrupted before it finished."

def status_lines(content):
    return [
        b["thinking"]
        for b in content
        if b["type"] == "thinking" and b["thinking"]
    ]
```

**Fixture 1: normal order.** Use an empty reasoning `thinking` block, then an update with its own `signature`, then `tool_use`. An update sits directly before the call it introduces and after any reasoning block. Expect one line.

**Fixture 2: server tool.** Repeat fixture 1 with `server_tool_use`, which updates also introduce.

**Fixture 3: skipped update.** Include three tool calls with an update before only one. Claude Fable 5.2 writes at most 1 update per call and can omit any of them.

**Fixture 4: interleaved thinking.** Mix reasoning blocks and updates in one response, since both can appear together, and also cover a response without interleaved thinking.

**Fixture 5: empty update.** An update can be blank under every `display` value. Expect no output, not an empty row.

**Fixture 6: early stop.** A response that stops on `max_tokens`, `model_context_window_exceeded` or `stop_sequence` soon after a tool call or result can end with an update standing in for the unfinished work. Under `"updates"` its text equals `INTERRUPTED`, as it does under `"summarized"`. With `"titles"` a newline follows that sentence, and with `"omitted"` the text is empty. The block does not appear when Resumable Messages is turned on.